A woman who runs a small bookkeeping practice has forty new contacts in HubSpot and has never written down what her best customer looks like. She wonders what her leads will be compared against when Claude ranks them.

The lead-triage skill in Anthropic's Small Business plugin (GitHub repository anthropics/knowledge-work-plugins) scores company fit from 0 to 25, as one of four dimensions that make up a 0–100 composite. Fit is measured against an ideal customer profile, or ICP, which describes the industry and company size an owner wants. When the owner hasn't stated an ICP, the skill uses a default: any industry, 1–50 employees. A lead from a twelve-person firm therefore falls inside the default size range, and a lead from a 300-person company falls outside it.